**`server/discover` and the MCP Tasks extension**

The `server/discover` response is where a Model Context Protocol server declares support for the Tasks extension under SEP-2663 (created 2026-04-27). Inside `result`, the server's `capabilities` object holds an `extensions` object, and the Tasks identifier appears there with an empty object as its value. SEP-2663 has Final status and stands as a historical record, while the current specification is authoritative.

```json
{
  "result": {
    "capabilities": {
      "extensions": {
        "io.modelcontextprotocol/tasks": {}
      }
    }
  }
}
```